Claude for Manufacturing, a Claude plugin with connectors for Autodesk Fusion, Infor, Microsoft 365, and Oracle NetSuite, also has a route for systems that lack a connector. Anthropic's changelog tells users to save regular exports from such a system to Microsoft 365. Claude then works from the exported files stored there.